`await client.files.download(fileId)` produces a response object in the Claude API TypeScript SDK. That object is not the file's bytes. Reading them takes a second awaited call, `response.arrayBuffer()`, and only after it resolves can the content be written or processed. The method belongs to the Files API, which needs SDK 0.119.0 or later, takes no beta header, and isn't offered on Amazon Bedrock or Google Vertex AI.

```typescript
import Anthropic from "@anthropic-ai/sdk";

const client = new Anthropic();
const response = await client.files.download("file_011CNha8iCJcU1wXNR6q4V8w"); // response object
const bytes = await response.arrayBuffer(); // the file's content
```